Anthropic's text watermark is not described as certain to disappear under custom sampling. The stated risk is that output "might not" carry it when `temperature`, `top_p`, or `top_k` has a non-default value on Claude Opus 4.6, Claude Sonnet 4.6, Claude Opus 4.5, Claude Sonnet 4.5, Claude Haiku 4.5, or Claude Opus 3 (model access on request). Since the watermark, Anthropic's mark on text from supported Claude models, cannot be counted on in that case, a developer who needs it omits all three parameters from Claude API requests.